The booking bot of a bicycle repair shop, running on `claude-opus-5-6`, must repeat "quote labor and parts separately" after its history is condensed. The developer's first attempt placed the reminder right under the summary, above the recent exchanges.

With compaction on the Claude API (beta, header `compact-2026-09-04`) and preserved thinking, a system message before or between the kept turns (those following the compaction block) invalidates every kept thinking block after it. A restated instruction, effort level or tool change belongs directly after the new `user` message, so `messages` run:

```text
1. compaction block
2. kept turns, if any
3. new user message
4. role: "system" message
```

The reminder is item 4. On later requests the bot leaves those entries as they are and adds new turns after the system message.